Accountability rests with a person rather than a model, and that is why communities can trust the process, according to Nayid Orozco. In practice, Claude speeds up translation, tagging, and a first-pass grade, while a trained staff member compares that output with the original report, keeps or changes the grade, and owns the decision. Orozco, Prosper Global's AI Solutions and Delivery Manager, was describing how Claude is used in CARM, the organization's community feedback mechanism, where it "never makes the final call."